A logistics company keeps its shipment-tracking tools on Model Context Protocol (MCP) servers inside a private network, and a developer wants Claude to reach them. She hopes that choosing the right model will give her a more settled version of the connection feature, so she compares `claude-opus-5-6` with `claude-haiku-5-5`.

The feature she needs is MCP tunnels on Claude Platform, which connect a workspace to private MCP servers. Model choice does not change their maturity: MCP tunnels are in research preview on every model, and no model offers them at a later stage. Research preview means they come "as-is", without any uptime, support or continuity commitment, and Anthropic may modify or discontinue them at any time. The transport also depends on Cloudflare, which makes no availability commitment for it. She can pick her model on other grounds and request access at `https://claude.com/form/mcp-tunnels`.